**Do Bash edits show up in Review Session Changes in VS Code?**

*Question:* Claude sometimes changes files through shell commands when I'm in auto mode. Will I see those files in VS Code's Review Session Changes, or do they slip past it?

*Answer:* You will see them if the project is a Git repository. Claude Code 2.1.348 (December 15, 2026) added files that Claude changes with Bash commands to Review Session Changes in VS Code. Two conditions came with the addition: it covers changes made in auto mode or bypass permissions mode, and it works for Git repositories only. In a folder that isn't a Git repository, don't rely on that view to list files changed through Bash.